The zoom-cobrowse-sdk skill, a reference skill in the partner-built Zoom plugin, sets a completeness test for Zoom Cobrowse SDK demos. In its words: "If a demo only has one generic "session" user, it is incomplete for real cobrowse operations." The SDK has two distinct roles, the customer who shares a browser session (`role_type=1`) and the agent who views or assists (`role_type=2`), and a demo is expected to show them separately.